Model support for Resumable Messages, the Claude Platform beta feature (header `resumption-2026-10-08`) for continuing stopped turns, spans five families:

* Opus: `claude-opus-5-6`, `claude-opus-5-5`, `claude-opus-5`, `claude-opus-4-8`
* Sonnet: `claude-sonnet-5-6`, `claude-sonnet-5-5`, `claude-sonnet-5`
* Haiku: `claude-haiku-5-5`
* Fable: `claude-fable-5-2`, `claude-fable-5-1`, `claude-fable-5`
* Mythos: `claude-mythos-5-2`, `claude-mythos-5-1`, `claude-mythos-5`

Opus has the most supported models, with four, and Haiku has one.